**Design note: credentials and limits for an unattended Claude service**

Our nightly job runs in GitHub Actions, calls the Claude API and starts Claude Managed Agents sessions (Anthropic's managed harness for autonomous agents). Nobody watches it, so credentials have to stay valid without manual work.

**Signing in to the Claude API.** We use Workload Identity Federation in place of a long-lived static API key. Available since May 4, 2026, it accepts short-lived OIDC tokens issued by an identity provider we already have. GitHub Actions is supported, as are AWS IAM, Google Cloud, Kubernetes, Microsoft Entra ID, Okta, SPIFFE and more. The issuer and the federation rules are defined in the Claude Console. Token exchange and refresh happen automatically in the SDK, so we write no renewal logic.

**Credentials the agent uses.** Managed Agents keeps these in vaults. Since May 6, 2026, vault credentials of type `mcp_oauth` can be refreshed in the background, and we plan to use that type for this reason.

**Hearing about changes.** Managed Agents gained webhooks on the same date. The event types include session lifecycle events and vault lifecycle events, so we subscribe to learn about both our runs and our credential stores.

**Knowing our ceilings.** Hard-coding rate limits would leave us with numbers that someone must keep current. The Rate Limits API, released April 24, 2026, lets an administrator query programmatically the limits configured for the organization and for its workspaces. An administrator's script will read them, and we will size the job's concurrency from the result.